Hana runs an online ceramics shop and has Claude write a listing line for each new piece. She wants every line in the same order of item, glaze and size, and she has been reformatting them by hand. Flawed pieces sold as seconds also need a label that she keeps adding herself.

One-shot and multi-shot prompting, which give Claude sample input/output pairs inside the prompt, are especially useful for both of her needs: getting consistent, well-formatted outputs and handling tricky edge cases reliably. One pair sets the format, and another covers the seconds:

```
<sample_input>
Blue glazed mug, holds 350 ml
</sample_input>
<ideal_output>
Mug | Blue glaze | 350 ml
</ideal_output>

<sample_input>
White bowl, 15 cm, small chip on rim
</sample_input>
<ideal_output>
Bowl | White glaze | 15 cm | Second: chipped rim
</ideal_output>
```